A risk team coordinator has a dozen colleagues with deadlines approaching. She would like to remind them all at once, without approving twelve messages one by one and without pestering anyone who heard from her on Monday.

The gap-surfacer skill in the regulatory-legal plugin of Anthropic's claude-for-legal repository addresses both wishes. It tells Claude to record reminder timestamps in the tracker, `gap-tracker.yaml`, to avoid repeat nags. A due-date reminder is proposed only if none was sent in the last 7 days.

Batches are allowed, but they still require per-send confirmation. Previewing the batch, for example "you're about to send 12 DMs", and waiting for her yes counts as confirmation. Silently firing the batch does not. The skill calls auto-sending without confirmation the most irreversible action in the plugin, because the content may be wrong and the recipients have no way to check it.